**Pre-release runbook for a Bedrock service upgraded to `anthropic` 1.x (Python)**

Run these checks on a service that calls Claude through Amazon Bedrock, after its code has been moved from `anthropic` 0.x to 1.x. The example keeps its code in `service/`.

**1. Confirm the environment.** With 1.x installed, run:

```
python -c "import anthropic, httpx2; print(anthropic.__version__)"
```

The command imports the SDK along with `httpx2`, the maintained fork of `httpx` that 1.x uses as its HTTP layer, and prints the SDK version.

**2. Compile the upgraded code.** This must pass:

```
python -m compileall -q service/
```

**3. Run the type checker,** if the project has one configured, such as `pyright` or `mypy`. Nearly every call site that the upgrade missed is a type error on 1.x. Run the test suite as well if it works without credentials.

**4. Trace the region for each Bedrock client.** List every `AnthropicBedrock()` and `AsyncAnthropicBedrock()` construction. The client first uses `aws_region=`, next `AWS_REGION` / `AWS_DEFAULT_REGION`, and last the region configured for the boto3 session or `aws_profile`; 1.x now consults the profile for this lookup. For a construction without the argument, read the env files, Dockerfiles, deployment manifests and AWS profile config.

- A region is demonstrably provided: leave the call unchanged.
- No region is provided: add `aws_region=` or set `AWS_REGION`.
- The files do not settle it: record the call site as needing a region, and do not invent one.

Hardcode `"us-east-1"`, the implicit default of 0.x, only on confirmation that it was the region in actual use.